The `quote-build` skill in Anthropic's Claude for Manufacturing plugin has a rule for a schedule export that exists but is stale. Claude should state the shop load as of the export's last refresh rather than as current, since an old load picture has missed everything booked since. Citing the plugin's shared file `absent-is-not-zero.md`, the skill calls a stale figure presented as current "the worst available outcome."